**Inclusion vs. consistency on the Access Transparency log: which do I call when?**

They answer different questions about Anthropic's transparency log (beta), both under `/v1/compliance/transparency_log/` in the Compliance API.

- `GET /inclusion` concerns one event. It returns a proof that the event is present at its position under a checkpoint, the signed statement committing to the log's contents.
- `GET /consistency` concerns history. It returns a proof running from a checkpoint you already hold to the latest one, showing that the log only grew in between.

Neither response needs to be taken on faith. You check the returned hashes against a signed checkpoint. Both endpoints are conveniences, and every proof can also be computed from the log's Merkle hash tiles.